Every few seconds, a veterinary-clinic scheduling backend polls its helper agents to learn whether any is stuck waiting for a sign-off or for a lookup in the clinic's calendar. The polling loop grows with each helper added.

Claude Managed Agents (beta) makes it unnecessary. Each subagent runs in its own thread, but when one needs the client, its request is cross-posted to the primary thread. This covers a tool call paused for approval (under `always_ask`, or `auto` with no determination) and a call waiting on a custom tool result. The event's `session_thread_id` names the thread it came from, so watching the session stream is enough. Answer with `user.tool_confirmation` or `user.custom_tool_result`.

One case stays off that stream: a call the server denies under `auto` is not cross-posted. It appears only on the subagent's own thread stream, and the subagent keeps running.